**The three questions of Targeted Discovery**

The data-context-extractor skill, in the data plugin of Anthropic's anthropics/knowledge-work-plugins repository, gives Claude three domain-specific questions to ask during Targeted Discovery, the Iteration Mode step that gathers context on one domain for an existing data analysis skill. They are: "What tables are used for [domain] analysis?", "What are the key metrics for [domain]?" and "Any special filters or gotchas for [domain] data?" The bracketed `[domain]` stands for the domain that was identified as needing more context.